# Welcome memo: our Safety Cases tooling on Google Cloud

You are joining the group that handles Safety Cases for our workloads on Claude Models on Google Cloud (Anthropic managed). This memo covers what the job involves and how our service connects.

**The deadline.** Once Anthropic sends us a Safety Case, we get 7 calendar days, and noticing the case, investigating it, and responding all come out of that time. We therefore use the Safety Cases API, a beta part of the Compliance API, so that our service picks up each new case, pulls its flagged messages, and delivers our response.

**The setup.** We began by turning on the Compliance API, which is also step one on Claude Platform and on Claude Platform on AWS. The paths split from there. Claude Platform teams create a Console Admin API key, AWS teams allow IAM actions and use AWS credentials, and we grant IAM permissions and authenticate with Google Cloud credentials.

**The permissions.** A caller needs the permissions for Safety Cases, and the role `roles/claude.admin` includes them. They apply to every workspace, so we keep the list of holders short.

**The models.** The beta's supported models, by family:

- Fable: `claude-fable-5-2`, `claude-fable-5-1`, `claude-fable-5`
- Mythos: `claude-mythos-5-2`, `claude-mythos-5-1`, `claude-mythos-5`, `claude-mythos-preview`
- Opus: `claude-opus-5-6`, `claude-opus-5-5`, `claude-opus-5`, `claude-opus-4-8`, `claude-opus-4-7`, `claude-opus-4-6`, `claude-opus-4-5-20251101`
- Sonnet: `claude-sonnet-5-6`, `claude-sonnet-5-5`, `claude-sonnet-5`, `claude-sonnet-4-6`
- Haiku: `claude-haiku-5-5`, `claude-haiku-4-5-20251001`